An integration that tracks Claude Tag domain entries through the Activity Feed will lack one thing: what each path pattern says. No rule event holds that text, so edits to it stay invisible when a `ccr_agent_proxy_rule_updated` event is compared with the prior event of the same `rule_id`. Whenever the integration needs the present wording, it has to read the domain entry itself. Only Claude Enterprise organizations have access to the Claude Tag API, which is a beta feature.